**Feeding Claude Enterprise data to a SIEM or an asset platform**

Normalized, enriched Claude Enterprise activity and compliance data can be delivered to SIEMs (security information and event management systems), data lakes, compliance archives and security agents through the Claude connector from Beacon Security. A different need, finding coverage gaps, drift and identity risk by comparing Claude Enterprise directory and access artifacts with the other assets and exposures in a stack, is met by the Axonius Asset Cloud. Each is a Claude Compliance API integration.